Prompts for a pharmacy shelf-labeling product were tuned on Claude Opus 4.8, and the team wants to stay on it. A developer deleted `speed: "fast"` from the main request code and closed the task. A reviewer asks whether that was the only spot.

It may not be. Fast mode was removed for Claude Opus 4.8 on November 30, 2026, and `claude-opus-4-8` requests with `speed: "fast"` return an error, though the model remained available. Three places need attention:

1. Direct requests to the model: remove `speed`.
2. Claude Managed Agents: update each agent that sets `speed: "fast"` on Claude Opus 4.8.
3. Fallbacks: if fast mode requests can fall back to Claude Opus 4.8, check that model's fallback entry. The Fallback with fast mode guidance says what to set for `speed` with server-side fallback and with the SDK middleware.